**Timeline: how four Claude Code features developed from 2.1.208 to 2.1.211**

In this stretch of releases of Claude Code, Anthropic's coding tool, three features changed in one version and were refined in a later one, and a fourth was repaired at the end.

**2.1.208.** Screen reader mode arrived as an opt-in, plain-text rendering for people who use screen readers. Users could switch it on with `claude --ax-screen-reader`, with `CLAUDE_AX_SCREEN_READER=1`, or by adding `"axScreenReader": true` to settings. Vim mode gained the `vimInsertModeRemaps` setting, which lets a two-key insert-mode sequence, `jj` for example, act as Escape.

**2.1.210.** Screen reader mode began to speak permission mode changes aloud as the user cycled through modes with Shift+Tab. Memory handling changed too. The MEMORY.md index has a read limit, and a memory write that left the index over that limit now produced an explicit error where there had been silent truncation.

**2.1.211.** The over-limit warning for the memory index was narrowed to measure only loaded content, so frontmatter and HTML comments stopped counting toward it. In vim mode, the substitute commands `s` (character) and `S` (line) started working in NORMAL mode, matching vim's behavior. Claude in Chrome received two changes: validation of file-upload paths was hardened, and the `save_to_disk` option on screenshot actions began writing the image to disk and returning the path. Before this release `save_to_disk` did nothing.